# Design note: keeping a secret on the Agent Proxy's side

**Context.** Claude Code's self-hosted Agent Proxy runs in your network and can attach a credential to a session's request. Its secrets file, its own cloud identity, and credentials saved in your organization's settings are the three places a credential can come from. This note covers a setup in which secrets stay with the proxy.

**Approach.** A secret reference is the way to keep a secret on the proxy's side. The proxy's secrets file, a YAML file on the proxy's machine, has one job per entry: it states which hosts may receive the secret and where the value lives. The location can be a file, an environment variable, AWS Secrets Manager, or Google Cloud Secret Manager, and the proxy reads the value itself.

**Optional setting.** The proxy can be set to refuse secrets from your organization's settings. Anthropic continues to store whatever is saved in those settings even with the refusal turned on.

**Known exceptions.** A secret from the secrets file, or a Google Cloud ID token that the proxy creates, isn't sent to Anthropic except in three cases:

1. An Anthropic host appears in the entry's `allowed_hosts`.
2. A service echoes the value in a response to the session.
3. A call that uses the proxy's cloud identity returns the value to the session.

The second and third cases put the value in front of the session, and what a session reads can reach Anthropic, for example in the session's transcript.

**Review item.** Read each entry's `allowed_hosts` list and look for Anthropic hosts, since that list decides the first case.